Vault secrets need to reach the API without being saved in Terraform state or in a plan. The beta Anthropic Terraform provider handles this with write-only arguments on the `anthropic_beta_vault_credential` resource, of which `secret_value_wo` and `token_wo` are two. The input side needs attention as well: declare each variable that supplies such an argument with `ephemeral = true`.

```hcl
variable "service_secret" {
  ephemeral = true
}
```